"Claude Code in Action" is a free course about Claude Code, Anthropic's AI coding agent. It is hosted at anthropic.skilljar.com/claude-code-in-action. The Claude Code communications kit includes the course in its links directory, next to the Claude Code docs home at code.claude.com/docs and the quickstart, so an admin running a rollout can point developers to it.